A log line beginning "Skipped disabled listener" in the email-agent demo (Anthropic's claude-agent-sdk-demos repository, TypeScript) means a listener script exported both `config` and `handler` but had `enabled` set to false. Such a listener is absent from the results of `getAllListeners()` and `getListener(id)`. A file missing either export is not registered either. These checks come from `ListenersManager`, which accepts a listener when it exports a `handler` plus a config like this one:

```typescript
export const config: ListenerConfig = {
  id: "unique_listener_id",
  name: "Human Readable Name",
  enabled: true,
  event: "email_received"
};
```